**My loop crashed on a `wait` call before any job had started**

Odd one! I declared the `wait_20261101` tool for async tools on the Messages API. Early in a conversation, `claude-opus-5-6` called `wait` although my list of running calls was empty, and my handler blew up. I thought that couldn't happen.

**Answer:** It can. As soon as the wait tool is in `tools`, Claude can call `wait` in any response, whether or not an async call is running. The response has a `stop_reason` of `tool_use` and a block like this:

```json
{ "type": "tool_use", "id": "toolu_02", "name": "wait", "input": { "timeout_seconds": 120 } }
```

Your application has to answer wait calls, so cover the empty case in a loop that you write yourself. The SDK's tool runner doesn't support async tools.